**Creating a memory store or listing memory stores from TypeScript (beta)**

To make a new memory store, an application posts to /v1/memory_stores, and to see the existing stores it sends a GET request to that endpoint. The Anthropic TypeScript SDK wraps both requests in its beta namespace, so the calls begin with `client.beta`, where `client` is the SDK client. The POST comes back as a `BetaManagedAgentsMemoryStore` through `client.beta.memoryStores.create`, and the GET comes back as a `BetaManagedAgentsMemoryStoresPageCursor` through `client.beta.memoryStores.list`. Request parameters appear here as `params`.

```ts
// POST /v1/memory_stores
client.beta.memoryStores.create({ ...params });
// GET /v1/memory_stores
client.beta.memoryStores.list({ ...params });
```